**Stop pasting the house rules into every request**

Priya maintains a payments service and built a refactoring agent with the Claude Agent SDK for Python. Each prompt she sends starts with the same forty lines about naming style, the build command, and why the service is split into three layers.

That material belongs in a `CLAUDE.md` file or in `.claude/rules/*.md` files. These give an SDK agent persistent context about a project: coding conventions, build commands, architecture decisions, and instructions. When `setting_sources` (spelled `settingSources` in TypeScript), the option that picks which filesystem settings load, includes `"project"`, the SDK reads these files into context at session start.

```python
options = ClaudeAgentOptions(
    setting_sources=["project"],
    allowed_tools=["Read", "Edit", "Bash"],
)
```

Priya moves the forty lines into `CLAUDE.md` and shortens her prompt to the actual task. The agent follows her conventions without her repeating them.